**Later fast mode toggles in Claude Code**

Fast mode toggles after the first one in a Claude Code conversation still have a caching cost. Fast mode and standard speed hold separate prompt caches, so each toggle reads uncached whatever the destination speed doesn't have cached. Toggles aren't limited to the ones you make. When Claude Code changes speed on its own, for example by falling back to standard speed after a rate limit and returning to fast mode later, each of those changes counts as a toggle.